A pet-sitting marketplace wants an alert whenever a single matching run by its agent costs more than two dollars. The developer converted the cost field to a number, compared it with 2, and now gets paged for almost every run.

The unit is the problem. On a Claude Managed Agents (beta) session, `usage.list_cost.amount` is a whole number of cents stored in a string, accompanied by a currency code. An `amount` of `"187"` with `"currency": "USD"` means $1.87, which is below the threshold. Parse the string and compare in cents, as in this Python snippet:

```python
list_cost = {"amount": "187", "currency": "USD"}

cents = int(list_cost["amount"])
if cents > 200:
    print("Run cost more than $2.00")
```

The figure is the session's cumulative consumption priced at public list rates. Fetch the session after it goes idle so that the check sees the latest total.